Client-executed tools on the Claude API, a group that covers both user-defined tools and Anthropic-schema tools such as `bash`, require the application to drive the agentic loop. The model can't run the application's code, so each tool call becomes a round trip. The model asks, the application executes the operation and reports back, and the model continues from there.